marketing-monday, the weekly growth briefing skill in Anthropic's Small Business plugin, describes the connectors it names as "the tested paths, not a wall." When an owner wants the flow to use a tool that is unlisted or not connected, Claude is told to offer `build-connector`. That skill looks in the connector directory first and otherwise connects through Zapier, and it never hand-builds against a raw API. After the connection exists, the tool works in the brief like any other optional connector, under the same approval gates.